A careful developer at a publishing house unzips a script-generated deck, reads its XML, and thinks two elements appear in an odd order. The deck opens fine, but he is tempted to rearrange them.

The `pptx` skill in Anthropic's anthropics/skills repository says never to reorder the children of `<p:presentation>` in a deck made with the `pptxgenjs` library. The library writes `<p:notesMasterIdLst>`, the list of notes masters, right after `<p:sldIdLst>`, the list of slide ids, and it points both masters at one theme part. According to the skill, PowerPoint reads that arrangement without trouble. If the element is moved, the same deck becomes unopenable. The developer should leave those children in the order that `pptxgenjs` wrote them.